quote-build, the quoting skill in Claude for Manufacturing, tells Claude to count order history in code. The number of orders, the number for this customer, the number of closed work orders and the dates they span are each produced by running a filter over the data. Each count is then recorded, together with its filter, in the figures block defined in `shared/computed-figures.md`. The skill's reasoning is that a count written from memory misses an order, and the one missed tends to be the customer's own.